# Worked example: moving a budgeted pipeline from Google Cloud to Microsoft Foundry

A document pipeline has three stages, and each sends Messages API requests with extended thinking, the legacy setting `thinking.type: "enabled"` plus `budget_tokens`. Triage runs on Claude Haiku 4.5, analysis on Claude Opus 4.5 and drafting on Claude Sonnet 4.6. The pipeline currently uses Claude Models on Google Cloud (Google managed), and the team is weighing three destinations.

| Stage and model | Google Cloud (Anthropic managed) | Foundry hosted on Anthropic | Foundry hosted on Azure |
| --- | --- | --- | --- |
| Triage, Claude Haiku 4.5 | Available | Available | Available |
| Analysis, Claude Opus 4.5 | Available | Available | Not listed |
| Drafting, Claude Sonnet 4.6 | Deprecated | Deprecated | Not listed |

Staying on Google Cloud and switching to the Anthropic managed offering alters nothing for this feature. Both Google Cloud offerings mark Claude Opus 4.5 and Claude Haiku 4.5 available, and both mark Claude Opus 4.6 and Claude Sonnet 4.6 deprecated.

Microsoft Foundry hosted on Anthropic covers all three stages too. It belongs to a group of five offerings with identical support, whose other members are the two Google Cloud offerings, Amazon Bedrock (bedrock-runtime) and Claude Platform on AWS.

Azure hosting is where the pipeline splits, since only triage is covered. On Microsoft Foundry, Claude Opus 4.5, Claude Opus 4.6 and Claude Sonnet 4.6 are listed for extended thinking under Anthropic hosting alone.

Reading across a row, a status never flips. A platform either lists the model with its usual label or omits it, so no destination makes the Claude Sonnet 4.6 budget anything but deprecated. For the drafting stage, the migration is to remove the budget, set the type to `"adaptive"` and pick an effort level.